**An exported JSON config copied into the local directory isn't read**

Dropping an exported **JSON config** file into the local `configLibrary` directory has no effect in Claude Desktop on third-party (3P). That directory holds `_meta.json` and the saved `<id>.json` configurations, but the app doesn't pick up an exported file placed there. To load the file, open the in-app configuration window (**Developer → Configure Third-Party Inference…**) and choose **Import configuration…**.